**My full-conversation replays contain the user's last message twice. I manage the message thread myself in Python. What did I mess up?**

Check when you write to your history. If you add the new messages before calling the API, a replay that sends `history + new_messages` includes them twice. For hand-managed message threads (beta) on the Claude Messages API, record a turn only once its request has succeeded:

```python
history.extend(new_messages)
history.append({"role": "assistant", "content": reply.content})
previous_id = reply.id
```

The first line stores what you sent, the second stores Claude's reply content as an assistant message, and the third saves the `id` that the next continue request passes as `previous_message_id`. Skip these lines when `reply.stop_reason == "refusal"`; in that case set `previous_id` to `None`.